Detecting that a memory has changed does not require downloading its text. A response that uses `view=basic` returns `content` as `null`, yet it still reports the content's hash and its size in UTF-8 bytes, because those values are always populated regardless of `view`. On the Anthropic Terraform provider's `anthropic_beta_memory` resource, which manages a text document in a memory store, they appear as `content_sha256` and `content_size_bytes`.